**I'm new to the TypeScript Agent SDK. Sometimes a turn runs that I didn't start, and its frames have no `user_message_uuid`. Is that a bug?**

No, that is expected. `user_message_uuid` echoes the ID of the message of yours that a turn is answering. When Claude Code generates the prompt itself, the turn answers no message of yours at first, so its frames have nothing to echo. The prompt that continues an interrupted turn under `CLAUDE_CODE_RESUME_INTERRUPTED_TURN` is the exception and follows its own rules.

An echo can still appear later. If Claude Code picks up a regular message of yours (one without `isSynthetic: true`) between tool calls, the turn answers and echoes that message from then on. This pickup echo needs Agent SDK v0.3.265 or later; earlier versions echo nothing on these turns.